**I can't find a `memories.create` permission**

*Where is it? I want a service to add and edit individual memories on Claude Models on Google Cloud (Anthropic managed), and I see nothing named for memories.*

No such permission exists. Memories and memory versions fall under the IAM permissions of the memory store that holds them. Writing a memory needs `memoryStores.update`:

```
POST   /v1/memory_stores/{memory_store_id}/memories               (create)
POST   /v1/memory_stores/{memory_store_id}/memories/{memory_id}   (change)
DELETE /v1/memory_stores/{memory_store_id}/memories/{memory_id}   (delete)
```

Reading uses `memoryStores.get`, which covers the store itself, its memories and its version history. For your service, `roles/claude.user` or `roles/claude.admin` supplies both permissions. `roles/claude.viewer` supplies only the read permission, so its writes fail with HTTP 403.